A platform administrator named Hana supports two teams. One reaches Claude through AWS and the other through Google Cloud. Both want to list the jobs in their environments, and both have asked her which secret to put in the request.

They are calling the beta List Work Items endpoint, `GET /v1/environments/{environment_id}/work`, and the right credential depends on where the call goes. At `api.anthropic.com`, the endpoint takes the environment key as a bearer token and rejects a Claude API key. On Claude Platform on AWS or Claude Models on Google Cloud (Anthropic managed), the request uses that platform's credentials instead of the environment key.

Hana therefore tells the AWS team to sign the request with their AWS credentials, for example with curl's `--aws-sigv4` and `--user "$AWS_ACCESS_KEY_ID:$AWS_SECRET_ACCESS_KEY"`. The Google Cloud team sends `Authorization: Bearer $(gcloud auth application-default print-access-token)`.